**Design note: handling token trouble for linked customers**

Our app uses Linked billing in Claude Platform OAuth (beta). Each customer has a user profile in our organization and a connection that ties their Claude organization to it. This note covers recovery when an active connection's OAuth tokens cause trouble.

We branch on whether the customer approved `offline_access`, because that scope is what gives a connection a refresh token.

**Without a refresh token,** we keep the connection and ask the customer to approve once more with the same `scope`, which yields a new access token. A leaked access token is the exception. A repeat approval leaves it unrevoked, so we unlink before asking.

**With a refresh token,** relinking an active connection always starts with an unlink, even if we no longer hold that token. When a refresh returns `invalid_grant`, or a failed refresh has made us stop refreshing the customer, we don't relink straight away. The on-call engineer first rules out a suspension and a fault on our side.

Relinking is scheduled in advance. Between the unlink and a successful exchange of the new approval's code, nothing can be billed through the connection. We pick a time with a person in the customer's organization who has the Admin or Billing role.

The sequence is fixed. We unlink if the profile reads **Linked**. We then request approval against the existing user profile with an unchanged scope that contains `offline_access`. Last, we replace the saved `connection_id` and OAuth tokens with the new values, and the profile returns to **Linked**.